**Where Zoom's notifications go after they arrive**

Hana runs operations software for a sales team and wants managers alerted when a customer call begins or ends. Nobody in her app requests these updates; Zoom sends them when things happen. She needs a layout for receiving and processing them.

The partner-built Zoom plugin's REST + webhooks chaining guide gives one in its reference architecture, under the name Zoom Event Pipeline. It has these stages in order. Zoom sends to a webhook ingress, the receiving endpoint, which performs signature verification and URL validation. The ingress passes events to a queue. Event processors take them from the queue. The last stage is state projection and downstream notifications, which is where Hana's manager alerts belong. The same guide's failure-handling minimums say webhook ingestion should always return `200` after durable enqueue or local persistence.